**Q: I put a narrow scope on our agent's credential, so access is locked down on our side. Is that enough for workload authorization grants in self-hosted Claude Managed Agents?**

The real limits come from the authorization server. By default, any caller who has a role on your self-hosted Claude Managed Agents server can create agents and vaults, and creating them means choosing the scope. Your narrow scope therefore doesn't stop such a caller from picking another one. Look at the authorization server's rules as well: a rule wider than a single agent admits other agents. In this beta feature, where your server trades a signed grant for an agent's OAuth access token, review those rules before setting up grants.